**Quick status check on Claude's thinking feature: stable or preview, on which platforms, and ZDR-eligible?**

Thinking, configured through the `thinking` field of a Messages API request, is stable on each of these platforms:

- Claude API
- Amazon Bedrock
- Amazon Bedrock (bedrock-runtime)
- Claude Platform on AWS
- Claude Models on Google Cloud (Anthropic managed)
- Claude Models on Google Cloud (Google managed)
- Microsoft Foundry

It's eligible for ZDR (zero data retention), with one caveat: restrictions apply to Covered Models.

A few options inside the feature still need a beta. `block_binding` requires `thinking-binding-controls-2026-08-01`, the `display` value `"updates"` requires `thinking-display-updates-2026-08-18`, and `"titles"` requires `thinking-display-titles-2026-12-01`. Extended thinking, the `"enabled"` type with a token budget, is deprecated.